Claude for Manufacturing's root-cause-capa skill draws a firm line in its statistical process control check: "Control limits are not specification limits." It calls confusing the two the most common error in this area and notes that the confusion goes both ways. A process can be inside spec and out of control, and it can equally be in control and producing scrap. The skill therefore tells Claude to report against both sets of limits and to label which is which.